# Code review: a Python loop over List Plugins

This Python function uses the `requests` library to collect Plugins created in 2026 from the Claude API endpoint List Plugins (`GET /v1/organizations/plugins`), part of the Plugins API for Claude Enterprise organizations only.

```python
URL = "https://api.anthropic.com/v1/organizations/plugins"

def plugins_2026(headers):
    found, params = [], {"limit": 500}
    while True:
        body = requests.get(URL, headers=headers, params=params).json()
        found += [p for p in body["data"] if p["created_at"].startswith("2026")]
        if len(body["data"]) < params["limit"]:
            return found
        params["page"] = body["next_page"]
```

**The page size is out of range.** `limit` runs from 1 to 100, with a default of 20, so 500 is not a valid value.

**The stop condition can lose data.** A response holds `data`, the array of Plugins, and `next_page`, a token sent back as `page` (at most 2048 characters). A short page, or even an empty one, can arrive while `next_page` is still set. Only a null `next_page` marks the end.

**The date check belongs in the query.** The endpoint takes `created_at[gt]`, `created_at[gte]`, `created_at[lt]` and `created_at[lte]` as RFC 3339 timestamps, and they can be used together.

**Request count matters.** The limit is 300 requests per minute for the organization the key was created in, or for the parent organization when the key has no organization of its own. Every Plugins API `GET` and validation request draws on that same allowance.

```python
def plugins_2026(headers):
    found = []
    params = {
        "limit": 100,
        "created_at[gte]": "2026-01-01T00:00:00Z",
        "created_at[lt]": "2027-01-01T00:00:00Z",
    }
    while True:
        body = requests.get(URL, headers=headers, params=params).json()
        found += body["data"]
        if body["next_page"] is None:
            return found
        params["page"] = body["next_page"]
```